Tomás is writing an internal tool for a game studio, where staff rotate between titles. His function for taking someone off a team's workspace currently accepts a person's name and a team nickname, and he needs to know what the Claude API actually expects.

The Delete Workspace Member endpoint of the Claude API identifies its target with two path parameters, both strings. `workspace_id` is the ID of the Workspace, and `user_id` is the ID of the User. They go into the URL itself:

```
DELETE /v1/organizations/workspaces/{workspace_id}/members/{user_id}
```

His function should therefore take IDs instead of names. A workspace ID looks like `wrkspc_01AbCdEfGhJkLmNpQrStUvWx`, and a user ID looks like `user_01WxYzAbCdEfGhJkMnPqRsTu`. The workspace ID comes first in the path, after `workspaces/`, and the user ID comes last, after `members/`.